Claude Tag can alert a Slack user group, such as an on-call rotation, when asked to notify it. Claude mentions the group, and Slack then notifies the group's members. The wording of the request matters. If Claude writes the group's @handle as plain text rather than as a mention, Slack notifies no one, so the request should say to notify the group and not merely to include its handle.